**Q: What's a quick component experiment for the SRE agent breakout that touches runbook handling?**

Remove `procedure_runner`. In the SRE agent breakout of Anthropic's `agent-sdk-workshop`, component selection is one of the things participants tinker with, and dropping the `procedure_runner` component is a suggested experiment. The question to answer is whether the agent still walks through the steps of a runbook systematically without it, or whether it skips around. A runbook is the written procedure for an incident, and RB-001 is the one that matches the mock checkout alert. The test prompt "Is there a runbook for this? Walk me through it." suits a comparison with and without the component.